A design systems lead named Aiko uses the Claude desktop app rather than a terminal, and she wants the plugin that helps Claude Code champions plan hack days and office hours. The Champion Kit plugin can be installed from inside the app in four steps.

First, she opens the **Code** tab and starts a local session. Next, she clicks **+** beside the prompt box and selects **Add plugins**; if the menu shows **Plugins** instead, she selects that and then **Browse plugins**. She finds `champion-kit`, selects it and chooses a scope. Her user account is the usual choice. Finally, she types `/champion-kit:` in the prompt box, and the plugin's commands appear.